**Keeping Claude off external sites while people still browse**

An organization may want staff free to visit outside websites in the Claude desktop app's Browser pane while Claude neither reads those pages nor acts on them. Setting the managed key `browserExternalPageTools` to `"disabled"` produces that result. Local development isn't cut off, since Claude's tools continue to work on dev server previews in the Code tab. This is a desktop app control, with no effect in the Claude Code terminal CLI.